An empty cell in a fund table can mean that a platform answered without the figure, or that nothing has answered at all, and an advisor needs to know which. The first case reads "not available", with the platform's reason on a line below the table. The second reads "— pending [source]", naming the likely supplier, such as an unconnected platform, a `PARTIAL` read, an errored call, a fund document or the advisor. Anthropic's alts-brief skill, in the Claude for Financial Advisors plugin, applies both markers to its position and metrics tables.